On a youth football league's admin server, a Rust job needs to store a fixture file that Claude created so coaches can fetch it. The draft code plans to save it in the shared folder under whatever name the file already carries. That folder also holds hand-edited schedules.

Fetching the file is a Files API task. In the Anthropic Rust SDK, `download` takes the file's ID, and `save_to` writes the result to disk; each step is followed by `.await?`:

```rust
client.files().download(file_id).await?.save_to(path).await?
```

The naming plan is the risky part. This call overwrites `path`, so if the created file's name matched a hand-edited schedule, that schedule would be replaced. The developer should choose `path` in the job's own code, for example a name built from the league's season and round in a folder reserved for generated output, instead of reusing the file's own name.